Your Git access token stays outside the sandbox even while an agent pushes commits. Self-hosted Claude Managed Agents achieves this by routing Git traffic through your server: the server forwards the traffic to the host and adds the token as it passes. The agent works on a clone that can be in place when the session starts, reading code and pushing changes from it. A Git host you haven't allowed can't be used by any session.